# Scopes that depend on a partner

Permissions on an Enterprise Admin API key are called scopes, and several tasks in Claude Enterprise open up only when two scopes sit on the same key. Three patterns account for these pairings.

**A write scope and its read scope.** Write and delete scopes grant changes without granting the read endpoints. A key with `write:plugins` can upload plugin versions, but reading plugins and their settings takes `read:plugins` as well. One scope breaks the pattern: `write:ip_allowlist` both reads and replaces the organization's IP allowlist (those endpoints are in beta), so it needs no companion.

**Two write scopes together.** `write:members` covers role changes and invites, and `write:rbac_groups` covers groups and their membership. Three actions require both at once: giving a member the `managed` role through a role change, giving the `managed` role on an invite, and assigning groups on an invite.

**Two Compliance API read scopes together.** To learn who made a Security posture attestation, a key can hold `read:compliance_user_data` and `read:compliance_org_data`. Either one alone falls short. Like all Compliance API scopes, they work only while the Compliance API is on.

That last pairing has a single-scope alternative. The audit scope, `read:org_audit`, reads who made an attestation without any partner. Both routes carry the same condition: the key sees this detail only where the endpoint returns it for the organization.

| Task | Scopes on the key |
|---|---|
| Change and read plugins | `write:plugins` and `read:plugins` |
| Assign `managed`, or assign groups on an invite | `write:members` and `write:rbac_groups` |
| Read who made an attestation | `read:compliance_user_data` and `read:compliance_org_data`, or `read:org_audit` alone |